**When someone uses Auto mode in Claude Desktop on 3P with Foundry, is anything checking what Claude does? And does that check send anything off the machine?**

Yes to both. In Auto mode, a safety check reviews Claude's actions and blocks the ones that it judges risky. Sessions ask your model provider, here Microsoft Foundry, to perform that review. Each request that asks for the review describes the session to the provider, with details such as folder paths and a user name.

Claude Code, which runs Claude Desktop's sessions, also has a built-in check that reviews actions when the provider doesn't. That built-in check ends on February 16, 2027.